A test that passes on a local machine but fails in CI may be reading the wall-clock time, which is one form of hermeticity bug. An invented incident dated 2026-06-02 uses exactly this as its root cause: the test read the wall clock and came out green locally and red in CI, and the remedy was handed to the owner of the test. That incident is INC-2006, a thread labeled as a fictional test fixture in Anthropic's `anthropics/oncall-kit` repository on GitHub.